Maintainers of an open-source mapping library run their coding agent at `max` effort. After switching models from Claude Fable 5.1 to Claude Fable 5.2, they find extra helper sessions whose only job was to check changes the main agent had just written. Nobody recalls configuring that.

The pattern matches something Anthropic observed. In an agentic coding product, at higher effort levels such as `xhigh` and `max`, Claude Fable 5.2 used subagents (agents to which it delegates work) to review its own work. Given the same tasks, Claude Fable 5.1 did not.

Because subagents can make up a large part of a session's cost, the maintainers should check which model their subagents use by default. They should change the subagent tool's description only if Claude Fable 5.2 starts more subagents than the tasks need, and review existing delegation instructions before doing so.